`gateway.replicaCount` is how a Helm deployment of a Claude Enterprise MCP tunnel stays inside the client limit while its certificate option changes. Tunnel clients are pods and hosts, and all installs together may have at most three. Choose the second install's value so that the total, including the install that is still running, doesn't pass that number. With more than three clients, one of them can be refused.